**Troubleshooting: unexpected results when checking an EFS workspace on Claude Platform on AWS**

These entries cover Enterprise Frontier Safeguards (EFS), which is in beta, after you have turned it on for a workspace in the Claude Console.

*Symptom: **Cases, transcripts** reads **Not copied to your storage**.*
You see this value on the Workspaces page, under **Data retention** for the selected workspace. You can fix it yourself. Open the workspace's Data retention page, choose your bucket under **Safety Case and Transcript storage**, and click **Save**.

*Symptom: **Cases, transcripts** is absent, or names some other bucket.*
The expected value is the bucket selected under **Safety Case and Transcript storage**. For either mismatch, contact your Anthropic account team, and keep real traffic away from the workspace until you have done so.

*Symptom: objects keep arriving under `slab/`, but the bucket is shared.*
New objects under `slab/` or `safeguards-data/slab/` normally signal that the bucket selection is in effect. When a second workspace was already sending data to that bucket, the signal is unreliable. Ask your Anthropic account team before moving real traffic over.

*Symptom: AWS CloudTrail has fewer `Encrypt` and `Decrypt` calls than you sent requests.*
This is normal for a customer-managed key. After the key takes effect, CloudTrail shows these calls, but it does not show one per request.

*Symptom: a log entry shows a caller you don't expect.*
Your own CloudTrail logs are how you see who reaches the S3 bucket and the key. Key calls from outside your team should carry `userIdentity.invokedBy` with the value `aws-external-anthropic.amazonaws.com`. Report any other caller to your Anthropic account team.